Yusuf runs infrastructure where a proxy already handles Google authentication for every outgoing call. The application containers behind it hold no Google credentials, and he has considered feeding the Claude client a dummy token just to satisfy it.

`AnthropicGoogleCloud` in the Anthropic Python SDK has an argument for this case. Setting `skip_auth=True` is meant for pre-authenticated proxies and makes the client skip token attachment. The usual credential order of `token_provider`, then `credentials`, then Application Default Credentials does not apply when it is on. Yusuf pairs it with `base_url`, which overrides the derived gateway URL for every route:

```python
from anthropic import AnthropicGoogleCloud

client = AnthropicGoogleCloud(
    base_url="https://proxy.example.com",
    skip_auth=True,
)
```

Two limits apply. `skip_auth` has no environment variable, so it is set in code. It is also mutually exclusive with the credential arguments, so it cannot be combined with `token_provider` or `credentials`.